The `/legal-clinic:customize` skill in Anthropic's legal-clinic plugin lays out five steps for Claude. First, it reads the config holding the clinic profile. Second, it shows a grouped map of that profile with a one-line summary of each current value. Third, it asks what the user wants to change. Fourth, it makes the change, and fifth, it closes. The fourth step has its own order: show the current value, ask for the new value, explain what changes downstream, confirm, and write it to the config.